Six headings organize each competitor's profile in a brief made with Anthropic's Marketing plugin: company overview, messaging analysis, product/solution positioning, content strategy, strengths, and weaknesses. Under the overview go recent developments, the target audience, size or stage indicators such as funding and employee count if available, and a single sentence of positioning. This profile layout is specified by the competitive-brief skill.